After years in a heavily customized editor, Wen kept pressing the wrong keys in Claude Code. Her fingers expected familiar combinations, including ones where two key presses follow each other, and she had taped a cheat sheet to her monitor to remember the defaults.

Claude Code 2.1.18 (January 23, 2026) added customizable keyboard shortcuts. The starting point was a slash command typed inside a session:

```text
/keybindings
```

The feature allowed keybindings to be configured per context, so Wen could set bindings for each context in which she worked. It also allowed chord sequences, meaning shortcuts made of several key presses in a row, which matched the two-step habits she brought from her editor. With her own bindings configured, the cheat sheet came down.